Learning Commons, a K-12 plugin in the Claude marketplace, supports three kinds of work once it is connected to Claude. According to its listing, a user can align with the academic standards of all 50 states, break those standards into granular learning components, and trace learning progressions. The second of these divides a standard into finer-grained parts.